Tuning the tool search tool in the Claude API starts with two steps. First, pick the 3–5 most frequently used tools and keep them non-deferred, which means leaving `defer_loading: true` off their definitions so they are in context from the start. Second, add a section to the system prompt that describes the categories of tools available, for example:

```text
You can search for tools to interact with Slack, GitHub, and Jira.
```